The shared company profile in claude-for-legal is a file of company-level answers that the legal plugins read. According to the ip-legal plugin's `cold-start-interview` setup skill, nine topics belong in it: practice setting, company name, industry, what the company sells, size, jurisdictions, regulators, risk appetite and escalation names. If the profile exists, these questions should not be asked again. Questions specific to one plugin, such as playbook positions, review framework, house style and supervision model, are kept per-plugin and stay out of the shared profile.